**Managing context without invalidating reasoning**

Where a conversation gets condensed determines whether earlier reasoning stays valid on preserved-thinking models such as Claude Mythos 5.2, Claude Fable 5.2 and Claude Haiku 5.5. If the application compacts the history in its own code, the transcript it sends has changed, and the Claude API's check of each `thinking` block against its recorded conversation sees an edit. If the work happens on the server, the client's transcript is the same, and that as-sent version is what gets compared. The server-side features that never register as edits are the API's threshold compaction and context editing.